A freelance developer watches Claude Opus 5.6 write several paragraphs in Claude Code before a safety check cuts the answer off. Since he never received a finished response, he expects the attempt to be free and leaves it out of his project cost estimate.

His estimate needs correcting. For Claude Opus 5.6, Opus 5.5, and Opus 5, a request blocked midstream, meaning after Claude starts responding, is charged. The input tokens and the tokens streamed before the block are billed at the rates of the model that produced them, which here is Opus 5.6.

A second charge can follow. If automatic model switching is on and the conversation moves to a less capable model after the block, that fallback response is charged separately at the responding model's rates, with a credit from Anthropic to compensate for the cache miss.